Before committing her team to connecting a model to their own tool, a backend lead asks how hard the work was for others and whether the model could take in whole files at once. Bito CEO Amar Goel addressed both questions in Anthropic's case study on Bito. On effort, he said: "Integrating Claude in Bito Wingman was seamless due to Anthropic's well-structured API and documentation." Wingman is Bito's coding agent. On capacity, he credited the extended context window, meaning the amount of material the model can consider together. According to Goel, it enabled both Bito's AI Code Review Agent and Wingman to analyze entire code files and complex pull request diffs, and so to provide detailed suggestions and architectural insights. Both statements describe Bito's experience as Goel reported it.